**Why the organization type matters when filtering members by role in the Claude API**

Filtering for `owner`, `primary_owner`, `membership_admin` or `managed` is accepted in a Claude Enterprise organization, whereas `developer`, `billing`, `admin` and `claude_code_user` belong to the set for Console and API organizations. Either kind of organization also takes `user`. A script therefore has to choose its role values according to the organization it queries. These values are passed through the `roles[]` parameter of the List Users endpoint, `GET /v1/organizations/users`.